The `AnthropicOkHttpClient`, `AnthropicOkHttpClientAsync` and `AnthropicBackend` builders in the Anthropic Java SDK v3 take one Claude API credential: `apiKey`, `authToken` or `configurationProvider`. Setting two on the same builder makes `build()` throw an `IllegalStateException` that names them. Neither `null` nor an empty `Optional` counts as set.

```java
// v2 sent both; v3 throws IllegalStateException
AnthropicClient client = AnthropicOkHttpClient.builder()
    .apiKey(apiKey)
    .authToken(authToken)
    .build();
```